**Which ID goes first when working with Claude Tag bundle domains and targets**

A path like /v1/organizations/claude_tag/bundles/{bundle_id}/targets/{target_id} names the bundle first, yet the Anthropic TypeScript SDK's beta method for it begins with the item's own ID. Acting on one existing item (`retrieve`, `delete`, and `update` for domains only) means passing `domainID` or `targetID` first. Adding to or listing a bundle's domains or targets, with `create` or `list`, means passing `bundleID` first.

```ts
// single item: item ID first
client.beta.organization.claudeTag.bundles.targets.retrieve(targetID, { ...params })
// create or list: bundle ID first
client.beta.organization.claudeTag.bundles.domains.create(bundleID, { ...params })
```